To tell from a Plugins API listing that members of a Claude Enterprise organization receive something other than a plugin's newest version, compare the ID of the served version with the ID of the latest one. In the example `sales-toolkit` plugin, members are served `pluginver_01Km7tL4pR9xF5sU2zV3jP6q` while the newer `pluginver_01Jd5sK2nQ8wE4rT6yU1iO3p` sits stored and unserved, because the plugin is pinned to the earlier version. Those IDs appear in `served_version_id` and `latest_version_id` respectively, and the pin is shown by `served_version_pinned` being `true`.